Telling hosts, panelists and attendees apart in a Zoom webinar takes two checks on the user object, with attendee as the fallback. First comes `user.isHost`. If that is not true, `user.userRole === 'panelist'` identifies a panelist, and a user who fails both tests is treated as an attendee. In the Meeting SDK webinars reference of the Zoom plugin for Claude, the Web SDK gets that object from `client.getUser(userId)` inside a listener for the `user-updated` event:

```javascript
client.on('user-updated', (payload) => {
  const { userId } = payload;
  const user = client.getUser(userId);
  // check user.isHost, then user.userRole === 'panelist'
});
```